The Claude Enterprise security center can be downloaded as a report for auditors. Owners and the Primary Owner, the roles able to open the page, can perform the download. The security center itself is a beta page in Organization settings that sets Claude's security settings for chat, Cowork, and Claude Code beside Anthropic's configuration best practices.